**Where the setup file's bucket details come from**

The setup file that an Organization Admin gets from the Claude Console, for an Amazon S3 bucket in an Admin API setup of Enterprise Frontier Safeguards (EFS, beta), is filled in from information given to Anthropic earlier. A team that has chosen an AWS account, bucket name and region but built nothing in AWS can already supply it, because creating the bucket first isn't required. The step that supplies it is registering the bucket, which creates an External Storage record.